**Where do the wallets and the contract sit in the tres-tx-story diagram? Can I move them?**

No, they stay put. The tres-tx-story skill, part of the TRES Finance plugin for Claude Code, draws a blockchain transaction as an SVG with a viewBox width of 640 and marks its node positions "do not change these". There are three nodes: a sending wallet on the left, the smart contract in the middle and a receiving wallet on the right. `node_centre_y` is the vertical centre line, computed from the number of non-gas arrows.

```
ViewBox width: 640
Left wallet circle:    cx=90,  cy=node_centre_y, r=46
Contract rect:         x=248,  y=node_centre_y-55, width=160, height=110, rx=12
Right wallet circle:   cx=550, cy=node_centre_y, r=46
```